# Support thread: "My server can't resume a conversation my laptop started"

**Developer:** I began a conversation with the Claude Agent SDK while signed in to our research organization. Our server, which belongs to our product organization, tried to continue it and received a 403 error. Would a different model avoid this?

**Support:** No. In the Claude Agent SDK and in Claude Code, continuing a conversation from another organization can return a 403 error whichever model you pick. The server needs a credential from the research organization, where the conversation came from.

**Developer:** I added one, and nothing changed.

**Support:** Check whether a key or token from the product organization is still set, and unset it first, because it can override your other credentials. After that, a workload such as a server or CI job should use the research organization's Workload Identity Federation settings. Signing in to the organization is the route for your own machine. If that organization has no sign-in or federation settings, use one of its Developer API keys.

**Developer:** What if we lose access to the research organization?

**Support:** Then start a new conversation.

**Developer:** We also call the Messages API on other clouds. What is the "account" there?

**Support:** For preserved thinking, which determines the earlier thinking blocks a model can use, it is your organization on the Claude API, Claude Platform on AWS, Claude Models on Google Cloud (Anthropic managed), and Microsoft Foundry. Amazon Bedrock uses your AWS account, and Claude Models on Google Cloud (Google managed) uses your Google Cloud project. Blocks from some models, such as Claude Opus 5.6, work only in the producing account or a linked one. Elsewhere the API drops them without failing the request.